The cowork-plugin-customizer skill, in Anthropic's knowledge-work-plugins repository, has Claude finish a customization with a summary of what was learned, grouped by where each item came from. Its example looks like this:

```markdown
## From searching Slack

- You use Asana for project management
- Sprint cycles are 2 weeks

## From searching documents

- Story points use T-shirt sizes

## From your answers

- Ticket statuses are: Backlog, In Progress, In Review, Done
```

The summary must always also show which MCPs were connected during setup and which the user should still connect, with instructions on how to connect them.